An engineer at a solar installer runs the Claude Enterprise MCP tunnel for a field-scheduling assistant on Helm, and makes Kubernetes Secrets by hand. He has a new credential from the Owner and is about to overwrite the existing Secret with it.

When you create the connect token's Secret yourself, the replacement uses a new Secret. This command prompts for the token, reads it silently with `read -rs TOKEN`, and stores it under the key `connect-token`:

```bash
(
  printf 'Connect token: '; read -rs TOKEN; echo
  [ -n "$TOKEN" ] && printf %s "$TOKEN" |
    kubectl -n mcp-tunnel create secret generic "tunnel-connect-$(date +%Y%m%d%H%M)" \
      --from-file=connect-token=/dev/stdin
)
```

The Secret's name carries a timestamp, and `kubectl` prints it; that name goes into `tunnel.connectTokenSecret` next. The old Secret remains, so he can switch back if the new pods don't become Ready. An install with another name uses it in place of `mcp-tunnel`.